Three attributes of the `anthropic_beta_plugin_marketplace` data source in the Anthropic Terraform provider have lists of named values: `default_installation_preference`, `source` and `sync_status`. For each of them, a value that the API does not yet name is returned as stored. `sync_status`, for example, names `success`, `in_progress`, `failed_content`, `failed_transient`, `failed_auth` and `failed_limits`, but a stored value outside that list comes back unchanged.

```hcl
data "anthropic_beta_plugin_marketplace" "example" {
  marketplace_id = "marketplace_..."
}

output "status" {
  value = data.anthropic_beta_plugin_marketplace.example.sync_status
}
```